**Our Claude Managed Agents sessions come in bursts, and I'd rather not keep a self-hosted worker polling an empty queue all night. Is there a way to start it on demand?**

Yes, use a webhook-triggered worker. In this pattern for self-hosted Managed Agents sandboxes (beta), you write a handler that wakes up when the `session.status_run_started` event fires, and it begins polling the queue at that point. No poller sits idle between bursts.

The trade-off concerns networking: you have to provide a webhook endpoint that Anthropic is able to reach. An always-on worker, by contrast, makes only outbound HTTPS requests. Webhook triggering is supported by the Python, TypeScript, and Go SDK workers and isn't supported by the `ant` CLI worker.